The distinction between running a script and reading it as reference should be explicit in an Agent Skill's instructions. Running is the most common case, and reading is meant for complex logic. For most utility scripts, meaning pre-made scripts bundled with the Skill, execution is preferred because it is more reliable and efficient. The wording tells Claude which is intended:

```text
Run `analyze_form.py` to extract fields
See `analyze_form.py` for the field extraction algorithm
```

The first line asks for execution, and the second asks for reading.